A form-filling guide, a detailed API reference and a utility script can all travel with one set of main instructions for Claude. In a custom PDF example these are `FORMS.md`, `REFERENCE.md` and `scripts/fill_form.py`, stored in `pdf-processing/` alongside `SKILL.md`, which holds the main instructions. None of the three extras is opened by default, because Claude reaches for each one only when it is referenced. On Claude Platform, such a directory is an Agent Skill, and the extra materials that it bundles are known as Level 3.